"She quietly looks at the wall, camera holds steady" is the kind of closing prompt that yields frozen video, and the QuickDesign skill calls it a frozen recipe. To end on a small movement payoff, the last segment needs concrete verbs, like lowering a hand, stepping back and giving a shrug-smile, paired with a starting image that catches the subject in the middle of a gesture. The skill's narrative-arc reference names these motion-verb action lines and an action-loaded reference, the latter made with nano-banana-2 when necessary.